Suppose the owner of a small mechanical firm asks Claude to start writing a response to a federal HVAC solicitation. Her company has completed one federal contract so far.

The grant-rfp-writer skill, part of Anthropic's small-business plugin, tells Claude to look for hard disqualifiers before drafting. A hard disqualifier is a mandatory requirement the bidder cannot meet, such as a required record of earlier contracts (past performance) set out in Section L of the solicitation. The skill's made-up example of a good reply reads:

```
NO-BID — mandatory past performance requires 3 federal contracts over USD 500k
in 5 years. You have 1 (USD 310k, 2024). Hard disqualifier in Section L.
Recompetes in 2029; two more qualifying contracts makes it a real target.
```

That reply names the requirement, states the shortfall, and says what would make the later recompete, when the work is bid again, worth pursuing.